A vineyard wants to compare, each autumn, how its irrigation agent's notes evolved from bud break to harvest. The developer plans to pull the whole trail once, in October.

That plan would likely come up short. Claude Managed Agents memory stores (beta) keep each memory version, the immutable `memver_...` snapshot made at every change, for 30 days after it's written. Past versions might be deleted after that. Recent versions of a live memory are always kept, but months of edits need exporting through the API while they're still retained. A Python job running well inside the 30-day window can collect them:

```python
versions = client.beta.memory_stores.memory_versions.list(
    store.id,
    memory_id=mem.id,
)
for v in versions:
    version = client.beta.memory_stores.memory_versions.retrieve(
        v.id,
        memory_store_id=store.id,
    )
    print(version.id, version.content)
```

The vineyard saves that output in its own storage.